**Continuing a Claude plan's chat on a Console API key**

When a Claude plan's chat is about to carry on using a Console API key, Claude Code halts first in two places: VS Code and `claude -p`. Getting past the halt takes an explicit step. Runs of `claude -p` accept `--allow-account-switch` or `--fork-session`, while VS Code users rely on the `/fork` command. This stop was introduced in Claude Code 2.1.348.